**For a simple function in the Computer Use Demo, a one-line docstring should be enough. Do I have that right?**

You do. The documentation guidelines for the Computer Use Demo in anthropics/claude-quickstarts ask for concise, single-line docstrings on simple functions. Complex functions need more: a brief description, the args or parameters if they are not obvious, the return value if it is not obvious, and any important notes about behavior. All public classes and methods should have docstrings. Beyond the code, contributors are asked to keep README.md up to date, to document new features and changes, and to use clear, concise language.